Shop support is the contact for questions about a Shop Pay account or a charge, and it can be reached at https://help.shop.app/en/shop/report-issue/contact-the-shop-support-team. Problems with Claude Duet itself take a different route: tell Claude Duet what happened in the chat, and it passes the report to Anthropic's team. Shop Pay is Shopify's wallet, available only in Claude Duet, a research preview for Pro and Max plans in the US.